**Q: Admins paste Slack channel and workspace IDs into our form by hand. What should we reject before calling the Claude Tag API?**

Mirror the three checks that the Claude Tag API (beta, Claude Enterprise organizations only) applies to Slack's own IDs, whether they're in a query parameter or under `slack` in a request body. It returns `400` when the ID:

1. Starts with the wrong letter. Channels start with `C` or `G`, and workspaces start with `T`, or `E` for an Enterprise Grid. The API's own `slch_` and `slws_` IDs fail this check.
2. Has anything other than capital letters and digits after its first letter, such as a lowercase letter or a space.
3. Is longer than 32 characters.